GitLab users saw two changes in Claude Code 2.1.259. Running `/install-github-app` within a GitLab repository began producing an explanation that the command is GitHub-only, along with a pointer to the GitLab CI/CD docs. Merge requests also started appearing as `MR !N` in the collapsed tool summary and refreshing the MR badge in the footer. That display comes from new recognition of the `glab mr` subcommands `create`, `merge`, `close`, `reopen`, `note` and `update`.